To keep test traffic from eating the capacity that real customers need, a developer on a bike-share support bot added a flag that makes the laptop build sleep between Claude API calls. Teammates forget to set it.

Claude Platform handles this with workspaces, which divide an organization's API usage while billing stays central. A common layout uses one per environment:

| Workspace | Purpose |
| --- | --- |
| Development | Testing and experimentation, with lower rate limits |
| Staging | Pre-production testing, with production-like limits |
| Production | Live traffic, with full rate limits and monitoring |

Rate limits are set under Rate limits in the Claude Console: pick the workspace from the **Workspace** dropdown and click **Edit** next to a model. A workspace limit can hold Development below the organization's limits but cannot raise them, and organization-wide limits always apply.